How many customers get their issue solved in the very first exchange, and how many tickets have to be passed up to a higher tier of support? For any ticket routing setup, including one using Claude, the first number typically benchmarks at 70–75 percent, with leaders at 80 percent or more. The second should be under 20 percent, and the best systems hold it to 10 percent or lower. These are the first-contact resolution rate and the escalation rate, respectively.